**Comparing a token's creator with runner account settings**

A plain string comparison is enough to match a session's creating user with the `CLAUDE_RUNNER_ACCOUNT_ID` of the spawn-runner hook or with the value given to `--lock-to-account`. In Claude Code self-hosted environments (public beta, Team and Enterprise plans) each is the same tagged `user_...` account ID, which you also get by dropping `user:` from `act.sub`. Tokens for service-identity sessions don't include it. In tokens for user-created sessions, the value is the `ccr:account_id` claim.